To refuse uploads that carry particular Microsoft Purview sensitivity labels, an AI security server keeps the GUIDs of those labels, listing every sublabel separately, since a file records just the label actually applied to it. In the beta file checks of Claude Enterprise Inference hooks, the server tests each `label_id` in the file frame's `labels` list, which holds at most 16 entries, and returns a deny when one matches. This comparison applies when the frame, the message describing the upload, has `sensitivity_labels.type` set to `found`.